An orchestrator claims a work item and launches a fresh container for that one self-hosted Claude Managed Agents session. The container needs the session's credential, and getting it there is the orchestrator's job. A worker that executes tools in its own process skips this step, because it picks the value up from the work item. For the launched container, set the option explicitly (`work_secret=` in Python, `workSecret` in TypeScript, `WorkSecret` in Go) or forward the environment variable `ANTHROPIC_WORK_SECRET`. Baking it into the image, writing it to a shared volume and logging it are all ruled out.